**Q: Since every session gets its own container in the claude-quickstarts self-hosted Docker demo, sessions are isolated from each other, yes?**

No. The demo uses one credential everywhere, the environment key. The host poller claims work with it, and the `on-work.sh` script passes it into each container. There, `ant beta:worker run` uses the key for the session's event stream, the lease heartbeat and the skills download. An agent runs arbitrary bash, so it can read its container's environment. The containers therefore limit the blast radius for the host, but not between sessions. The sibling `docker-memory/` variant in the same repository shows a per-session token split that isolates sessions from each other, and what that split costs.